# Worked example: a per-model token table in the Python Agent SDK

A developer runs a task with the Python Agent SDK (`claude-agent-sdk`) in which Claude starts subagents, and wants to see what each model consumed. The data is in `model_usage` on the final `ResultMessage`. This dict is keyed by model name and spans the whole query pipeline: main loop, subagents, compaction and Workflow agents.

```python
from claude_agent_sdk.types import ModelUsage


def print_table(model_usage: dict[str, ModelUsage] | None) -> None:
    for name, u in (model_usage or {}).items():
        print(
            u.get("canonicalModel", name),
            u.get("provider", "-"),
            u["inputTokens"],
            u["outputTokens"],
            u.get("thinkingTokens", "-"),
            u["costUSD"],
        )
```

**Key names.** Each value is a `ModelUsage` TypedDict. The SDK hands it over unmodified from the CLI process, so the keys are camelCase: `inputTokens`, `outputTokens`, `cacheReadInputTokens`, `cacheCreationInputTokens`, `webSearchRequests`, `costUSD`, `contextWindow` and `maxOutputTokens`.

**Row labels.** The dict key is the raw model string, which may be a provider-specific ID or an alias. `canonicalModel` gives the canonical ID used for the pricing lookup. `provider` says who served the model, with values such as `firstParty`, `bedrock`, `vertex`, `foundry`, `anthropicAws`, `mantle` and `gateway`. Either key can be missing, so the code supplies fallbacks.

**Thinking.** `thinkingTokens` is a subset of `outputTokens`. If a row showed 1,000 output tokens and 400 thinking tokens, the model generated 1,000 in total, not 1,400. The key needs SDK 0.2.150 or later, stays absent until a turn runs on a Claude Code version that records it, and isn't declared on the TypedDict, so `.get()` is the way to read it.

**Limits.** `costUSD` is computed client-side. Some helper calls outside the pipeline, such as token-counting requests, never appear in `model_usage`, and the table is an estimate rather than authoritative billing.